Choosing a model that reasons after each tool result on Amazon Bedrock (bedrock-runtime) means picking from its Messages API list. Claude Opus 4.6, 4.7, 4.8, 5, 5.5 and 5.6 are on it, along with Claude Sonnet 4.6, 5, 5.5 and 5.6. So are Claude Haiku 5.5, Claude Fable 5, 5.1 and 5.2, and two Mythos models, Claude Mythos 5.1 and 5.2. Claude Haiku 4.5 and Claude Opus 4.5 take part in beta, using deprecated extended thinking. The feature that they support is interleaved thinking.